**Can I script the tool exchange instead of running it live?**

*I'd like a fixed test for my retrieval app. Do I have to wait for Claude to call my search tool each time, or can I hand it the finished history?*

Hand it the history. One `client.messages.create` request to the Claude Messages API can replay the exchange as three messages: a user turn with a `search_result` block and the question, an assistant turn with optional lead-in text and a `tool_use` block, and a user turn whose `tool_result` holds a second `search_result`. The next reply from Claude Opus 5.6 can answer from both results and cite both. In this Python SDK example, `client` is an `Anthropic()` instance:

```python
from anthropic.types import (
    SearchResultBlockParam,
    TextBlockParam,
    ToolResultBlockParam,
    ToolUseBlockParam,
)

def result(source, title, text):
    return SearchResultBlockParam(
        type="search_result",
        source=source,
        title=title,
        content=[TextBlockParam(type="text", text=text)],
        citations={"enabled": True},
    )

knowledge_base_tool = {
    "name": "search_knowledge_base",
    "description": "Search the company knowledge base for information",
    "input_schema": {
        "type": "object",
        "properties": {"query": {"type": "string", "description": "The search query"}},
        "required": ["query"],
    },
}

response = client.messages.create(
    model="claude-opus-5-6",
    max_tokens=1024,
    tools=[knowledge_base_tool],
    messages=[
        {"role": "user", "content": [
            result(
                "https://docs.company.com/overview",
                "Product Overview",
                "Acme Dashboard is a monitoring tool for distributed systems.",
            ),
            TextBlockParam(
                type="text",
                text="What does Acme Dashboard do, and what plans is it available on?",
            ),
        ]},
        {"role": "assistant", "content": [
            TextBlockParam(type="text", text="Let me check the pricing information."),
            ToolUseBlockParam(
                type="tool_use",
                id="toolu_01A09q90qw90lq917835lq9",
                name="search_knowledge_base",
                input={"query": "Acme Dashboard pricing plans"},
            ),
        ]},
        {"role": "user", "content": [
            ToolResultBlockParam(
                type="tool_result",
                tool_use_id="toolu_01A09q90qw90lq917835lq9",
                content=[result(
                    "https://docs.company.com/pricing",
                    "Pricing Plans",
                    "The Starter plan costs $10 per user per month.",
                )],
            ),
        ]},
    ],
)
```